A cleanup script that clears out test environments in Claude Managed Agents (beta) should expect a 204 status for each one it removes. Environments are the templates used to start session containers. The script can find them by paging through `GET /v1/environments` with `limit` and `page`. For every environment it no longer needs, it sends `DELETE /v1/environments/{id}`.